# Troubleshooting: token counts for compacted, resumed or managed conversations

**Applies to:** the Claude API's beta `POST /v1/messages/count_tokens` endpoint.

**First step: find the code.** Open the response body and read `error.details.error_code`, which is where this endpoint's specific codes appear. A failure can also be one of the general HTTP errors shared by every method.

**The code starts with `compaction_`.** Compaction summarizes a conversation into a `compaction` block that later requests place first in `messages`. Six compaction codes come with HTTP status 400:

- `compaction_block_ambiguous`
- `compaction_block_misplaced`
- `compaction_content_mismatch`
- `compaction_nothing_to_summarize`
- `compaction_signature_invalid`
- `compaction_tool_changes_mismatch`

A seventh, `compaction_unavailable`, has status 529.

**The code starts with `resumption_`.** The `resumption` parameter lets you count a request that continues a paused turn, and that request must match the paused one in the fields this endpoint accepts. Status 400 accompanies `resumption_request_changed`, `resumption_token_invalid`, `resumption_token_required` and `resumption_token_unusable`. Status 529 accompanies `resumption_token_check_unavailable`.

**The call succeeds, but you want the count from before context management.** Context management governs how Claude manages context across requests, for example by clearing function results. Look at the response's `context_management` field, a `BetaCountTokensContextManagementResponse` that reports on what was applied to the message. Its `original_input_tokens` number is the token count as it stood before context management ran. The field may be null, in which case that number is not there to read.

**The count ignores your `compaction` setting.** This is expected. The endpoint accepts the `compaction` parameter without acting on it and counts `messages` as sent. The parameter cannot be combined with `context_management`.